**Do I end up with anything usable from Claude Academy's course for scientists, or is it only concepts?**

You build three things in AI Fluency for Scientists (beta), the Claude Academy course for working life scientists:

1. A workspace where Claude already knows your research, so you stop explaining it.
2. An agent that finds the new papers in your field and reports to you every week.
3. A benchmark of five tasks that shows whether a new model is better at your work.

Most of the 40 lessons are hands-on exercises in Claude, each taking 2 to 7 minutes, and no AI experience is needed to take the course.